Each item that a theatre's prop-tracking app sends to its agent gets a badge that starts as "pending". Stage managers' typed notes clear properly, but the inventory lookup results that the app returns never do. The code clears a badge only after first seeing the item in a waiting state.

In Claude Managed Agents, the badge should follow `processed_at` alone: `null` means pending, and a timestamp means acknowledged, even on first sighting. `user.define_outcome`, `user.custom_tool_result` and `user.tool_result` are processed on receipt, so they never show a `null` phase. In TypeScript, with `onQueued` and `onProcessed` as the app's own functions:

```ts
const stream = await client.beta.sessions.events.stream(session.id)

for await (const event of stream) {
  if (event.type === 'user.message' || event.type === 'user.custom_tool_result') {
    if (event.processed_at == null) onQueued(event.id)
    else onProcessed(event.id, event.processed_at)
  }
}
```